Finding out which stored agent a customized session came from is possible even when that session ran with different settings. In the Claude Managed Agents beta, a session created with per-session overrides (the `agent_with_overrides` form) does not get a fresh agent identity. The creation response shows the effective, post-override configuration, so a replaced system prompt or tool list appears as replaced. The link to the origin sits next to it: `id` and `version` on the response's `agent` object continue to name the base agent and its version.